**Can I choose what my teammates are called?**

*I'd like to say "ask the security one to recheck" in a later prompt, but I never know what my Claude Code teammates will be named. Who decides?*

The lead does. In a Claude Code agent team (experimental, off by default), the coordinating lead session gives each teammate a name at spawn time, and that name is the address any other teammate uses to message it. For names you can count on, state them in the instruction that spawns the team:

```text
Spawn two teammates to review PR #142. Call one "security" and the other "perf".
```

Your later prompts can then refer to each teammate by the name you picked.